**How far each Keycloak test change reaches in a Claude Managed Agents realm**

A Keycloak realm that serves as the authorization server for a self-hosted Claude Managed Agents deployment is verified with four deliberate, temporary misconfigurations. A test agent calls a tool under each one, and the session's deployment log shows the result. The four differ in which agents they can disturb.

**Role removal.** One realm role is taken from the test agent's user, and the agent calls a tool that needs that role. This is done for each role in turn, and the log must have `did not accept`. An agent that lacks a role still gets a token, which only the MCP server's audience and scope checks stop. This is the one change of the four that doesn't put other agents at risk.

**The MCP server's URL.** The URL is changed in the mapper of every scope. Again the log must have `did not accept`. Any agent can be stopped while the wrong URL is in place.

**The Custom audience mapping value.** This setting sits on the **Advanced** tab of the deployment's client. Changing it must produce an `answer` of `invalid_grant`, and it can stop any agent.

**The executor's claim name.** The `jwt-claim-enforcer` executor is pointed at a claim that grants lack, and the `answer` must be `invalid_request`. It has the same wide reach.

The split shapes the schedule. Three of the four changes can halt agents that have nothing to do with testing, so the rerun that follows any upgrade takes place while no agent works. After a change to roles, the test to repeat is the role removal.